**What "Org default" and "Role default" mean in `/model`**

Admins who want to set the model for members who haven't chosen one themselves can do so in the org console. Those members will find the entry marked "Org default" (or "Role default") when they run `/model` in Claude Code. The feature behind the label is support for organization default models, which was added in version 2.1.196.